Telling a finished answer from an unfinished one in a `/math-proof:siege` run takes no reading by the session that orchestrates it. The test is whether a query's file `{Q}.answer.md` closes with the end line `=== END OF ANSWER {Q} ===`, which workers write when they finish; `{Q}` is the query file's stem. A script applies the test, reports each query on its own line as "answered", "partial" or "no answer", and then prints the three counts in a "TOTAL (n queries): …" line. In the math-proof plugin this is the bookkeeping script's `answers` command.